**Q: Does Claude Tag read everything in our Slack once it's installed? We have a private channel with patient information.**

It doesn't. Using its own Slack access, Claude Tag can read a channel's full history only where it has been added, and it can't read private channels it isn't in. Never invite it to a channel that carries protected health information (PHI). Outside its channels, its own access is keyword search of public channels, like any workspace member's.

There is one exception: a member's own request. Once a member allows it, that person's own connectors, Slack included, reach whatever their account can reach. A member of your private channel who allows their Slack connector could therefore expose that channel to their own requests.